**`organization_instructions`**

The `organization_instructions` update records that the organization instructions, standing instructions for Claude that apply to every member, were added, edited or cleared. It appears in a `ClaudeOrganizationSettingsUpdated` activity from Anthropic's Compliance API (`GET /v1/compliance/activities`). The entry shows only whether instructions were saved and never includes their text. Read `previous_value` first and `current_value` second: false then true means added, true then true means edited, and true then false means cleared. This example shows an edit:

```json
{
  "type": "organization_instructions",
  "previous_value": true,
  "current_value": true
}
```